**I'm sitting for a state-specific exam, and a friend is in a NextGen jurisdiction. Am I right that the claude-for-legal bar prep skill would give us different essay formats?**

You are. In essay mode, the `/law-student:bar-prep-questions` skill in Anthropic's claude-for-legal repository matches the prompt format to the student's exam and jurisdiction. Students taking a state-specific exam, such as California or Louisiana, get that state's own essay format. Your friend in a NextGen Bar Exam jurisdiction gets the NextGen integrated performance task / short-answer format, per current samples released by the NCBE. A third group, students in traditional UBE states, gets the MEE format.